**Q: My multi-step agent feels slow because every stage goes back to Claude. Is that just how tools work, or is there another option?**

It is how regular tool calling works, and Programmatic Tool Calling (PTC) on the Claude API is the alternative. The Claude Cookbook PTC tutorial (November 24, 2025) shows the pattern you describe in its regular run with `claude-sonnet-4-6`: fetching expenses took one Claude API response, checking custom budgets took another, and the final analysis took a third. With PTC, Claude writes code that calls the tools inside the Code Execution environment, so each tool invocation no longer requires a round-trip through the model. For workloads with multiple tool calls, that substantially reduces end-to-end latency.